# Troubleshooting Claude Code: an expected view doesn't appear

**Symptom: pressing `Ctrl+T` changes nothing.**
`Ctrl+T` shows or hides the task list, Claude's to-do checklist for multi-step work. There are two things to check. First, Claude may not have created any checklist items yet, and with nothing to display the toggle has no visible effect. Second, the session may lack the task-tracking tools, and without them the list never fills. For a session that doesn't have those tools by default, set an environment variable at launch:

```bash
CLAUDE_CODE_ENABLE_TODO_TOOLS=1 claude
```

**Symptom: the task list seems to be missing items.**
The view displays at most five tasks at a time. Tell Claude "show me all tasks" to get the whole list. To empty it, say "clear all tasks".

**Symptom: no recap appeared when you came back to the terminal.**
The session recap is a one-line account of what has happened so far, shown when you return after stepping away. Claude Code generates it in the background only when the terminal is unfocused and three minutes or more have gone by since the last completed turn. The session also needs a minimum of three turns, and a recap never appears twice in a row. A two-turn session, a one-minute break, or a terminal that kept focus the whole time each explains a missing recap.

**Symptom: `/btw` in VS Code doesn't open a side question panel.**
`/btw` asks a side question that stays out of the conversation history. In the VS Code extension's chat panel it opens a dedicated side question panel, where follow-ups are also typed, in place of the overlay that the terminal uses. Check the extension's version, because the panel requires v2.1.227 or later.